**Anthropic gave our agency its own custom host for Claude for Government. I figure that's the only Claude for Government host we need to allow for Claude Desktop, right?**

Not quite. When Anthropic has provided your agency with a custom host, you must also allow access to the standard Claude for Government host. That applies to both Claude Desktop and the browser, so update the rules for app traffic and for browser traffic. Your Anthropic representative can name the standard host. Allowlist it by hostname, because Claude for Government does not publish IP addresses for its host, and connections use HTTPS on port 443. The sign-in service, a separate host that the representative provides, still needs to be reachable from the browser as well.